The Revax MCP for Claude exposes seven tools from Revax's tax research platform. Its Claude marketplace listing names them as `get_conversation`, `get_excerpt`, `get_research_progress`, `list_my_projects`, `research`, `search_documents`, and `search_my_conversations`. Revax itself is an AI tax research assistant for accountants and professional tax advisers, and these are the tools that the listing shows for it.